A Word file (.docx) cannot go straight into a `document` content block for Claude, and neither can an Excel file (.xlsx). Both are binary formats, which document blocks do not support, so the developer converts them to text or PDF beforehand. A Markdown (.md), .txt, or .csv file skips that work because it is already plain text. It is uploaded to the Files API, referenced by the resulting `file_id`, and labeled at upload with the MIME type `text/plain`.